**Q: Before I write my own diff script for consecutive Claude requests: does the platform already have something that explains why caching didn't kick in?**

It does, and the feature is called cache diagnostics. Prompt caching on Claude Platform reuses a cached prompt prefix from a recent request, and cache diagnostics exists to explain the misses. It takes a request, compares it with your previous one, and reports where the prompt prefix changed. That location tells you which part of your prompt-building code to inspect. The comparison you planned to script, current request against the one before it, is the comparison this feature performs.